**If I archive every workspace that uses our encryption key, will the Claude Console then let me delete the key's entry?**

No, archiving doesn't free it. **Delete encryption key** in the Claude Console removes Claude's record of a customer-managed encryption key (CMEK), and it's allowed only while no workspace uses the key. Archived workspaces count as users of the key, so a single archived workspace that uses it blocks the deletion. You also can't clear the block by detaching, since an attached key can't be removed or replaced. Where deletion is allowed, it can't be undone. Note that this action concerns the record in Claude; deleting the key in your key management service is a different action.